**Turning off inline shell execution in Claude Code extensions**

Skills, custom slash commands and plugin commands in Claude Code can all involve inline shell execution. A user who wants that switched off has had a single control for all three since release 2.1.91, with no need for a separate option per type. The setting added in that version is called `disableSkillShellExecution`.